A language-tutoring app has thousands of learners who all receive one long teaching guide. Its Python backend personalizes the Claude system prompt this way:

```python
system = f"Learner: {user_id}\n" + teaching_guide
if flag:
    system += grammar_drills
```

Every new learner pays to process the guide again. Claude API prompt caching reuses a prompt prefix only on an exact byte match, and interpolating a user or session ID gives each person a separate prefix, so nothing is shared across users. The conditional adds further splitting, because every combination of flags yields a distinct prefix.

To share one cached copy, the app keeps the system prompt identical for everyone and places a `cache_control` breakpoint, the marker ending the cached portion, on it. The learner ID and optional drill instructions go later, in `messages`, after the last breakpoint.